**Diagnosing an unknown problem in a running Claude Code session**

Sometimes Claude Code misbehaves and you can't tell whether the fault lies in the install, a setting, an extension, or how much context is in use. One automated check looks at all four of those areas, then suggests repairs, which it carries out once you approve them. To start that check, type `/doctor` at the Claude Code prompt while the session is running.